Sunita manages a product team whose organization on Anthropic's Claude API sits under a parent organization. She tries to bring in an outside designer who uses his own studio's email address, and the attempt comes back with HTTP status 400 and this code:

```
error_code: "cannot_invite_emails_with_unverified_domains"
```

The organization Invites resource defines this error precisely: the email address's domain is not one of the verified domains of the organization's parent organization. The comparison is therefore between the domain in the designer's address and the parent organization's verified domains, one level above Sunita's own organization. An address on one of those verified domains would not meet the error's condition.

This code is separate from `email_domain_not_allowed`, another 400 error about domains. That one refers to an allowed list of email domains to which the organization itself restricts invites.